Invalid JSON is one of the causes to rule out when a plugin doesn't load in a Claude Agent SDK session. The check applies only to plugins that ship a manifest, since a plugin can omit one and have its components auto-discovered from its folders. Where a manifest is present, the file to inspect for valid JSON syntax is `plugin.json`, inside the plugin's `.claude-plugin/` directory.